Ten minutes after shipping a shorter prompt for a hiking-route planner, the developer checks the organization's token report to measure the savings. The latest intervals are missing or nearly empty.

It is simply too early to look. In the legacy Usage and Cost API (`/v1/organizations/usage_report/messages`), usage data typically appears within about 30 minutes after an API request completes, and delays can be longer. The report aggregates usage into time buckets of a minute, an hour or a day, and returns a bucket only after it ends. The current UTC minute, hour or day is always left out. A bucket that ended in the last 30 minutes or so can still be incomplete or empty until its usage arrives.

The developer should compare buckets that closed well over half an hour ago. This legacy API serves Claude Console organizations; new integrations should use the Usage and Cost Analytics API (beta).